An MCP tunnel deployment on Claude Platform (research preview) places three participants inside your network. They are cloudflared, which is Cloudflare's open-source tunnel connector; the proxy, which is Anthropic's routing component; and the upstream MCP server, which is the private server that the proxy routes to. Two further participants are outside that boundary: the Anthropic back end, where requests originate, and the tunnel edge, a set of servers on the Cloudflare network.